Storage costs push the maker of a greenhouse-monitoring assistant on Claude Sonnet 5.5 to clean up history before resending it. The plan shortens old sensor readouts returned by tools, rounds the numbers in past tool calls and swaps leaf photos for thumbnails.

Each step is an edit under preserved thinking, the check that ties Claude Sonnet 5.5's `thinking` blocks to the conversation before them. Differences in tool-result text, `tool_use.input` values, image bytes and interior whitespace all count. So does every other difference outside the list of ignored cases, which includes `cache_control` markers, key order and tool order. Reasoning after the edit is lost (`drop_block`) or the request fails (`error`).

Content already sent should go back as it was. The API's own context editing and threshold compaction never count as edits, because the check compares the conversation as sent. The `prefix_diff.py` migration script confirms edits in captured requests.